# Code review: a launch script for the MCP Inspector web client

A teammate submitted this script for testing a Model Context Protocol (MCP) server on a shared machine:

```bash
export DANGEROUSLY_OMIT_AUTH=true
mcp-inspector --web --dev
echo "Visit localhost:6274"
```

**Line 1.** The web client is a single-page app in front of a small Node server that holds the real MCP connections and can spawn processes on the machine. For that reason each `/api/*` route checks a per-launch session token. `DANGEROUSLY_OMIT_AUTH=true` removes the check altogether and is acceptable only where nothing else can reach the port, which a shared machine does not guarantee. If the goal is a predictable token for scripting, set `MCP_INSPECTOR_API_TOKEN` to pin one.

**Line 2.** `--dev` is a web-only flag that starts the Vite dev server, and it matters to people modifying the Inspector. This script tests a server, so the production bundle fits. That bundle always ships in the published package, and a fresh source checkout builds it on demand at first launch. The mode flag can go too, because the web client is the default when none is given.

**Line 3.** Do not send people to a remembered address. The launcher prints a URL containing the token, and that URL is the one to open.

Suggested revision:

```bash
export MCP_INSPECTOR_API_TOKEN="$MY_TOKEN"
npx @modelcontextprotocol/inspector node build/index.js
echo "Open the URL printed above"
```